**Q: What's in the report claude-md-improver produces? I assume all the criteria count equally toward the score.**

They don't count equally. In the "CLAUDE.md Quality Report" from the claude-md-improver skill (CLAUDE.md Management plugin, anthropics/claude-plugins-official), commands/workflows and architecture clarity are each scored out of 20. Non-obvious patterns, conciseness, currency and actionability are each scored out of 15. Together the six add up to 100.

The report opens with a summary:

```
### Summary
- Files found: X
- Average score: X/100
- Files needing update: X
```

A file-by-file assessment follows. Each CLAUDE.md file gets a score and grade, a table with a score and notes for each criterion, a list of issues naming specific problems, and a list of recommended additions.